**`--user "$(id -u):$(id -g)"` for MCP Inspector bind mounts**

`--user "$(id -u):$(id -g)"` is the `docker run` flag to add on Linux when a host directory, rather than a named volume, is bind-mounted to `/home/node/.mcp-inspector` in the MCP Inspector container. A bind-mounted directory keeps its host ownership, while the image runs by default as the `node` user with uid `1000`. The alternative to the flag is to `chown` the directory to uid `1000`. With neither step, saves fail with `EACCES`.